**Finding a Claude Code prompt when you only remember what you pasted**

Sometimes the wording of an old Claude Code prompt is forgotten, and all that sticks is the long error log pasted into it. One word from that log is enough to search with. On Claude Code v2.1.314 or newer, open the history search with `Ctrl+R` and enter the remembered word to track down the earlier prompt.